Haiku 4.5 was the lowest-cost model in the ten-claim insurance adjudication eval of the Claude Cookbook cost optimization guide (August 9, 2026), at about $0.02 per task on the Claude API. Its accuracy did not meet the 10/10 quality bar: it scored 7/10 in the first trial and 4/10 in the second, a 55% pass rate overall. For that claims adjudication task, Haiku running alone was underpowered.